**I'm a second-year analyst, and a colleague mentioned an Investment Banking plugin for Claude. I assumed it only makes slides. Is that right, or does it do modeling too?**

It covers more than slides. According to its Claude marketplace listing, the Investment Banking plugin is for building four kinds of work product used in investment banking workflows: deal materials, strip profiles, pitch decks and merger models. Pitch decks are the presentation side, and merger models are the financial side; the listing's merger example is an accretion/dilution analysis for a $5B all-stock acquisition. On deal materials, one listed example drafts a Confidential Information Memorandum, and the strip profile example produces a one-page company profile for a pitch book.